**Worked example: swapping the model and dropping the system prompt for one Managed Agents session**

A developer has an agent in Claude Managed Agents, meaning a stored configuration of model, system prompt, tools, MCP servers and skills. She wants to see how a task goes on `claude-opus-5-6` with no system prompt, without touching the stored agent. The `agent_with_overrides` form of the `agent` parameter does this for a single session. In the Python SDK:

```python
session = client.beta.sessions.create(
    agent={
        "type": "agent_with_overrides",
        "id": agent.id,
        "model": "claude-opus-5-6",
        "system": None,
    },
    environment_id=environment_id,
)
```

This request shows all three states that an overridable field can take:

- `model` has a value, so it replaces the agent's value in full.
- `system` is `None` (JSON `null`), so the session runs with the system prompt cleared. List fields can also be cleared with `[]`.
- `tools`, `mcp_servers` and `skills` are omitted, so the session inherits them from the referenced agent version.

Clearing works without restriction for `system` and `skills`. The other three fields have exceptions, and the strictest concerns `model`: setting it to `None` would fail with a 400 error, `agent_model_required`.

The model swap has a side effect. Because the agent's whole `model` object is replaced, its `effort` setting stays behind, and this session runs at the default effort level of `claude-opus-5-6`. To pick a level, she would set `effort` inside the override's `model` object. A level that the chosen model doesn't support produces a 400 error.